Coming from scripting languages, the developer of a parking-permit portal expects to hand over plain strings and bare `true` values wherever the Claude assistant's setup asks for them. The Go types look far more nested than that, and she wants the rule behind them.

The Anthropic Go SDK follows two conventions for Claude Managed Agents parameters. A parameter that can take several shapes is a struct whose name ends in `Union`, and an `Of...` field picks the variant: `OfCloud` for a cloud environment, `OfLimited` for limited networking, `OfString` for a plain agent ID. Values are wrapped with helpers such as `anthropic.String(...)` and `anthropic.Bool(...)`.

Both appear in these fragments, the first from session parameters and the second from a cloud environment's configuration:

```go
Agent: anthropic.BetaSessionNewParamsAgentUnion{OfString: anthropic.String(agent.ID)},
```

```go
Networking: anthropic.BetaCloudConfigParamsNetworkingUnion{
    OfLimited: &anthropic.BetaLimitedNetworkParams{
        AllowMCPServers: anthropic.Bool(true),
    },
},
```

Not every field is wrapped: an environment's `Name` takes a plain string.